A doc artifact in Claude starts with a description typed into the chat. The user states what the doc should contain, for example: "Here are my notes for next week. Add them to a doc my team can edit. Include what's due, who owns what, and flag anything that carried over from last week." Claude then creates the doc right next to the conversation, and it can be shared with teammates once ready. The user's plan governs what can be created and shared.